A channel of the user's own, containing only the user and Claude, can run the same Claude Tag routines as a direct message (DM). Routines are recurring posts such as meeting prep notes or a weekly recap. A DM is readable only by the user, while in the channel the people the user invites can read the posts.